**Plugins stop updating by themselves in desktop app local sessions**

A team lead expects her plugins to update automatically in the Claude Code desktop app, yet her local sessions stay on old versions. She recently edited her settings by hand, and she has been updating plugins manually ever since.

After checking which marketplaces and plugins auto-update, she should look for settings errors, because these stop plugin auto-update in the desktop app's local sessions. To find them, she opens a terminal in the session's folder and runs:

```shell
claude doctor
```

She then corrects the settings errors it finds. One more step is easy to miss: after any change to auto-update or to settings, she has to quit the desktop app and reopen it.